Before an AI agent carries out an action with significant consequences, a person reviews it, working from a clear description of what is intended, and the approval decision is logged for audit. This arrangement is human-in-the-loop approval, which Anthropic's guide "Zero Trust for AI agents" lists as the Advanced tier of output filtering. The same guide holds that such review has value at every tier, Foundation and Enterprise included, and that high-risk actions make it absolutely necessary.